**Q: Deleting an RBAC Group via the Claude Platform Organization API: any catches?**

There is one, and it concerns where the group came from. Delete RBAC Group removes an RBAC (role-based access control) Group by its ID:

```
DELETE /v1/organizations/rbac_groups/{rbac_group_id}
```

Groups provisioned by an identity provider, identified by source type `"scim"`, cannot be deleted via the API while a directory is connected. The condition about the directory is specific to deletion. The rule for Update RBAC Group is stated without it: `"scim"` groups cannot be modified via the API.